**Q: I remember the accessibility-review skill in Anthropic's Design plugin wanting 4.5:1 contrast for normal text but only 3:1 for large text. Have I got that straight?**

Yes. In the skill's WCAG 2.1 AA quick reference, criterion 1.4.3 asks for a contrast ratio of at least 4.5:1 for normal text and at least 3:1 for large text. It appears under the Perceivable heading with three other criteria:

- **1.1.1:** non-text content has alt text.
- **1.3.1:** info and structure are conveyed semantically.
- **1.4.11:** non-text contrast is at least 3:1, which applies to UI components and graphics.

So the 3:1 figure shows up twice in that group: once for large text under 1.4.3 and once for UI components and graphics under 1.4.11.